**The model check shields blocks from the prefix check**

The model check asks whether the Claude model now reading a `thinking` block reads blocks from the model that produced it. In preserved thinking it runs ahead of the prefix check, which asks whether earlier conversation content is unchanged, and a block that fails the first test never gets the second. If a request moves a Claude Fable 5.1 conversation down to an older model that cannot read those blocks and also edits earlier content, the Claude API reports only `model_binding_mismatch`. This holds even when `prefix_mismatch_behavior` is `"error"`.